**Picking an effort level under a cost or latency constraint**

If the bill is the main concern and a loss of some intelligence is acceptable, the suitable value for the effort parameter on Claude Sonnet 5 is `medium`, which uses fewer tokens than the default `high`. If the job is brief and tightly bounded, or response time matters and the work does not demand much intelligence, `low` applies. Claude Sonnet 5 should be run at `low` only for those kinds of work.